Switching the `model` value can turn a working Claude API request into an HTTP 400 when `messages` contains an entry whose role is `system`. The accompanying error is `role 'system' is not supported on this model`. Adding a beta header is not the fix, because the feature has none: wherever it is available, the ordinary `client.messages.create` method in the Anthropic Python SDK sends it. What the request needs is a model from the subset that accepts this kind of entry, which is known as a mid-conversation system message.